A crossword publisher wants its editing agent to fact-check 500 clues at once. The developer knows Claude Code's `Workflow` tool and expects to reuse it.

That tool belongs to Claude Code's own dynamic workflows and is unrelated. For an agent built on Claude Managed Agents (beta), dynamic workflows are a setting in the agent's `multiagent` field. They let the agent write a program that runs many agents in phases in the background. Every agent in such a run uses tokens, so the setting is paired with a session budget. In Python:

```python
editor = client.beta.agents.create(
    name="Clue editor",
    model="claude-opus-5-6",
    system="Check crossword clues. For a large batch, start a workflow run.",
    multiagent={"type": "multiagent_20261001", "workflows": {"type": "enabled"}},
)
session = client.beta.sessions.create(
    agent=editor.id, environment_id=env.id,
    budget={"type": "limit", "max_list_cost": {"amount": "2500", "currency": "USD"}},
)
```

The amount is in cents, so `"2500"` is $25. Amazon Bedrock accepts only the `coordinator` type, which can't start runs.